**Q: First step when Claude uses tres-settings-management?**

Identifying the organization. The tres-settings-management skill, part of the TRES Finance plugin for Claude Code, tells Claude to confirm which TRES organization the user is connected to before doing anything else. It does so with a short GraphQL query against the TRES MCP GraphQL API:

```graphql
query { admin { orgName } }
```

The skill then has Claude report the result with the sentence "You're connected to **{orgName}**.", where `{orgName}` is replaced by the organization name that the query returns. This is the first of the skill's ground rules, and it comes ahead of reading or changing any Organization Setting or Platform Setting.